Broader schema support and better grammar compilation latency arrived on the Claude API on January 29, 2026, when a beta ended for Claude Opus 4.5, Claude Sonnet 4.5, and Claude Haiku 4.5. Haiku 4.5 had joined the supported models some weeks before, on December 4, 2025. Microsoft Foundry and Amazon Bedrock kept the beta status at that point. The feature in question, which provides guaranteed schema conformance for Claude's responses, is structured outputs.